"The rug doesn't come close to covering my floor, so I'm sending it back," a test customer writes. A conversation designer reviewing the exchange asks herself whether the bot should now request a reason for the return.

Under the `returns` skill in the support desk example of Anthropic's anthropics/single-agent-loop-kit repository, it should not. This instruction file, written for the made-up company Tamberwick Home, tells the agent to pick the closest return reason from what the customer already said. The choices are `too_small`, `too_large`, `changed_mind`, `defective` and `other`. The rug message already points to `too_small`, so no question is needed.

The skill allows a question in one case only: "Only ask when they gave no hint." A customer who writes nothing more than "I want to return this" has given no hint, and there the agent asks.